Support tickets at Fatima's online music school say only that "the lesson page won't load." Her code shows the same generic failure whether a Zoom lesson does not exist or the app's credentials have lapsed, and she wants to tell those cases apart.

The sample `getMeetingDetails` function in the meeting-details-with-events guide of the partner-built Zoom plugin for Claude (anthropics/knowledge-work-plugins repository) separates them by HTTP status. A 404 from the Zoom meetings endpoint is treated as the meeting not being found. A 401 is treated as an invalid or expired access token. Any other error is rethrown unchanged:

```javascript
} catch (error) {
  if (error.response?.status === 404) {
    throw new Error(`Meeting ${meetingId} not found`);
  }
  if (error.response?.status === 401) {
    throw new Error('Invalid or expired access token');
  }
  throw error;
}
```

With these messages, Fatima knows whether to check the meeting ID or the token.